`ManagedAgentsUserToolConfirmationEventParams::with()` takes two named arguments in PHP SDK 1.0.0 and later: `result`, set to `'allow'` or `'deny'`, and `toolUseID`, the ID of the paused tool event. The object it builds is sent to the Claude Managed Agents session through the beta `events->send()` method. In the example, `approve()` is a function the developer writes, either asking a person or applying a rule of their own. Unattended runs should answer `deny`.

```php
use Anthropic\Beta\Sessions\Events\ManagedAgentsUserToolConfirmationEventParams;

$client->beta->sessions->events->send(
    $session->id,
    events: [
        ManagedAgentsUserToolConfirmationEventParams::with(
            result: approve($event) ? 'allow' : 'deny',
            toolUseID: $event->id,
        ),
    ],
);
```